To avoid copying large files, a wedding photographer's developer placed shortcuts in the agent's upload folder that point to the main photo archive. Uploads to the gallery site are now refused, although every path starts with `/task/uploads`.

This is the file policy of the browser toolset (beta) at work: `BetaLocalFilePolicy` in the Python SDK, `BetaNodeFilePolicy` in TypeScript. The SDK resolves each upload path, following symlinks, and refuses any path outside the upload roots, the directories listed in `upload_roots` (TypeScript: `uploadRoots`). A symlink into the archive resolves outside them. Copy the photos for this job into the upload directory instead.

The developer's plan to move to a hosted browser needs care too. The shipped policy checks paths on the filesystem of the process that runs the SDK. It protects only a browser that shares that filesystem, and a remote browser gets no protection from it.